Which parts of a request have to stay frozen? The builder of a sailing route planner on Claude Fable 5.2 wants to tune some request settings per turn during very long passage-planning chats.

The preserved-thinking conversation check, which matches replayed `thinking` blocks against the conversation recorded in their `signature`, compares three things: `system`, `tools` and `messages`. Request parameters outside those three are ignored. A separate model check decides whether the current model can read a block at all, so switching models is its own question.

Long chats get one more allowance. After the Claude API's own threshold compaction, the check on `messages` restarts at the last threshold compaction block and ignores the messages before it. The `prefix_diff.py` script follows the same rule and says when it compared from such a block. Client-side compaction gets no such treatment, because it rewrites turns that were already sent.